Ex Parte's connector for Claude gives Ex Parte Enterprise users several ways to work with source documents from U.S. patent-litigation research. They can get the documents, read passages with page references, and inspect scanned-page images where those are supported. Longer source text can be continued in sections. Record permissions and document availability apply to all of these uses.